Every pattern generated by a knitting app for iOS 27 ends with the marker "END OF PATTERN", and a Swift helper chops off whatever follows. The developer would prefer that Claude halt at the marker. A second item on the wish list is opting in to an experimental API capability by adding a line to the request.

These are stop sequences and beta headers, two request-level options of the Messages API. An app built on Claude for Foundation Models, the beta Swift package for Apple's Foundation Models framework, can set neither, because Apple's provider protocol has no counterpart for them.

For output with a definite shape, the package does support structured output, on models whose capabilities include it:

```swift
@Generable
struct Pattern {
  @Guide(description: "Pattern title") var title: String
  @Guide(description: "Number of rows") var rows: Int
}

let response = try await session.respond(to: "Design a ribbed scarf.", generating: Pattern.self)
```

On a model without that capability, the package throws `LanguageModelError.unsupportedGenerationGuide`.